# Decision guide: design choices for a Zoom RTMS app

RTMS delivers media such as audio, video and transcripts from Zoom meetings, webinars and Video SDK sessions. The questions below draw on the SDK quickstart in the partner-built Zoom plugin in `anthropics/knowledge-work-plugins`, which covers the JavaScript package `@zoom/rtms` and the Python `rtms` module.

**Will you hold several connections at once?** In JavaScript, take the class-based approach. Call `rtms.Client.initialize()` once, create one `new rtms.Client()` per meeting, give each its own data callbacks, and pass each a different payload through `client.join(payload)`.

**How will you find a client again when its stream ends?** The Python example uses a dict keyed by `rtms_stream_id` from the webhook payload. When `meeting.rtms_stopped`, `webinar.rtms_stopped` or `session.rtms_stopped` arrives, it calls `leave()` on the matching client and deletes the entry.

**Do meetings and Video SDK sessions need separate join code?** They do not, since `client.join(payload)` handles both `meeting_uuid` and `session_id` transparently.

**How many video frames per second do you need?** `fps` accepts 1 to 30. Five or fewer is possible with JPG or PNG; anything higher, up to 30, requires H.264. The quickstart's own example chooses raw H.264 video of the single active speaker at 720p and 25 fps:

```javascript
client.setVideoParams({
  contentType: 3, codec: 7, resolution: 2, fps: 25, dataOpt: 3
});
```

**Is your audio a mixed stream?** If its metadata lacks a userId, the quickstart advises taking the speaker's identity from `onActiveSpeakerEvent`:

```javascript
client.onActiveSpeakerEvent((timestamp, userId, userName) => {
  console.log(`Active speaker: ${userName}`);
});
```